**Q: Now that Claude Haiku 5.5 is out, is Claude Haiku 4.5 gone? We haven't migrated yet, and I also want to set an effort level on it.**

Claude Haiku 4.5 is the previous-generation Haiku, and it is still served, so your integration keeps a model to call. Its context window is 200K tokens and its maximum output is 64K tokens, compared with 1M and 128K on Claude Haiku 5.5.

Setting effort isn't possible, because Haiku 4.5 has no `effort` parameter. Its reasoning control is manual extended thinking, where you specify a token budget for thinking through `budget_tokens`. Keep in mind for the eventual migration that Haiku 5.5 works the opposite way: it has `effort` and returns a 400 for `budget_tokens`.